An infrastructure engineer is asked to move her team's autonomous coding agents off laptops and into production. She needs a list of what she would have to build or assemble before she can estimate the work.

Anthropic's Warp case study describes the problems such teams found as agentic coding accelerated. The terminal was the natural home for local development work, but wasn't built for it. Running agents in the cloud required stitching together complex infrastructure with four parts: environments for agents to run, visibility into agent actions, tools to steer agents, and ways to continue work locally. Those four items make a starting checklist for her estimate. The case study presents them as the challenge facing Warp, which went on to launch a cloud agent orchestration platform called Oz.